Zoom Chatbot API requests carry a Bearer token, which is the `access_token` from a response that also contains `expires_in`, `scope` and `token_type`. The bot's backend obtains that response by authenticating with `CLIENT_ID:CLIENT_SECRET`, base64-encoded in an `Authorization: Basic` header, and sending a form-urlencoded POST to `https://zoom.us/oauth/token`. The Zoom plugin's OAuth flows guide (anthropics/knowledge-work-plugins) builds the one-field body for this Client Authorization (Chatbot) request with the `client_credentials` grant:

```javascript
const qs = require('query-string');

qs.stringify({
  grant_type: 'client_credentials'
})
```